**Trying a second idea from the same point in a chat**

Fatima, a graduate student, has spent an hour with Claude Code in VS Code working through her simulation code. She now wants to try a different numerical method from this exact point. Her habit has been to open a new chat and paste in a summary of everything so far.

The `/fork` command replaces the pasting. Claude Code 2.1.330 (November 20, 2026) added `/fork` to Claude Code in VS Code, where it forks a conversation after its last reply. Fatima types it in the chat and pursues the new method in the fork:

```
/fork
```

The same release added a second VS Code command, `/workflows`. It opens the agent map with running workflows, which is what she types when she wants to see which workflows are still going.